"Every change waits for your approval," says the Claude marketplace listing of a plugin that manages sitemaps and inspects URLs for indexing issues. The same listing says the tool retrieves queries, pages, clicks and positions, with AI Overviews and AI Mode results among the data it covers. These capabilities are attributed to Markifact's Google Search Console MCP, which is presented under the plugin name Google Search Console by Markifact.